**Users vanish for 20 minutes at a time. How often should my warm-up timer fire?**

Entries written by a `max_tokens: 0` pre-warm get no extra lifetime; the Claude API prompt cache TTL (how long an entry lasts) applies to them as usual. A 20-minute gap outlasts the default cache, which leaves you two options. Re-warm at least every 5 minutes, ideally just under the TTL. Or switch to the 1-hour TTL with `ttl: "1h"` and re-warm less often.

Scheduled re-warms are only needed for gaps longer than the TTL. During stretches when real requests arrive more often than every 5 minutes, they keep the cache warm themselves, so don't add an interval re-warm for traffic like that.